Of the game studios that use a dialogue-writing tool, some sent back an encryption key from their own cloud account and others skipped that step. The tool's Java provisioning code has to handle both groups.

Enterprise Frontier Safeguards (EFS) on Claude Platform treats a customer's key as optional. In the Admin API create-workspace request, `external_key_id` attaches the customer's registered key to the linked workspace, and it's set only if a key was registered. The Java name is `externalKeyId`, PHP uses `externalKeyID`, and C# and Go use `ExternalKeyID`. The code sets the field for studios with a registered key and omits it for the rest.

Attaching a key is permanent, and Anthropic's record of the key can't be deleted, even after the workspace is archived and the user profile is deleted. Anthropic doesn't check who owns a key, so the team confirms ownership before registering it.